A stargazing app has Claude write blurbs for a large catalog of celestial objects in the background. After hitting rate limits, the developer slowed the app's HTTP calls and packed far more work into each submission. Limits still show up.

The Message Batches API, which processes groups of Messages requests asynchronously, applies rate limits to two separate things. The first is the HTTP requests made to the Batches API. The second is the number of requests within a batch that are waiting to be processed.

Fewer, larger submissions ease only the first limit, since the queued requests count toward the second. The developer needs to pace both: keep HTTP calls to the Batches API modest, and hold back more blurbs until waiting requests have been processed. Processing might also slow down with current demand and request volume, which can cause more requests to expire after 24 hours.